Each Friday, an IT administrator at a publishing house, Omar, messages team leads to ask who has been using Claude heavily, then guesses at how much prepaid money is left. Several editors have also told him they've been cut off.

Claude Enterprise puts this information on one page, Organization settings > Usage. It lists month-to-date spending for each member and the current spend limit status. On self-serve plans, like Omar's, it also displays the credit balance; sales-assisted plans have no balance to show. The page is also where limits get adjusted, by Owners, Primary Owners, or custom roles with the Billing permission set to "Can manage". Omar can raise a seat type's default limit, or he can increase the limits of just the members who reached it, such as those editors.